For a simple loop where money is tight and neither voice nor product fidelity matters, QuickDesign's UGC video pipeline names a cheaper alternative to `seedance-2.0-r2v`. That alternative works for single segments only, since it lacks both `@Image1` references, which anchor identity and setting, and `audio_urls`, which carries a voice across segments. The QuickDesign skill lists it under the slug `kling-2.1-standard`.